The total for a fallback on Claude Platform is a sum of two items. Fallback sends a refused (declined) request to a different model. The first item is the refusal's charge, which is zero when that refusal isn't billed. The second is the retry's charge, set by the prices of the model that runs the retry. The two are independent: the retry is charged separately and added on top of whatever the refusal cost, even when that was nothing.